A network administrator's firewall blocks `api.anthropic.com`, yet the agency wants Claude Desktop to keep updating automatically. Claude for Government covers this case with **Check for updates on releases.claude.com**, a setting on the admin portal's **Config** page. It makes Claude Desktop check for updates on `releases.claude.com` instead of `api.anthropic.com`, and it is off by default.

With automatic updates left on, she turns the setting on and allows two hosts through the network:

- `releases.claude.com` for the update check
- `downloads.claude.ai` for new versions

Both hosts are needed, because one answers the check and the other supplies the new version. The setting applies to Claude Desktop 1.26832.0 or later, and earlier versions ignore it.